A junior associate is preparing her supervisor for a setup conversation and has been told that "vendors using our data for their models" is really several separate questions. She wants the list.

The cold-start interview of the commercial-legal plugin, in Anthropic's claude-for-legal repository, splits AI/ML training rights into seven dimensions:

1. Explicit training grants
2. Implicit grants via privacy-policy incorporation
3. Anonymization standard
4. Competitive contamination
5. Opt-out scope and durability
6. Output ownership
7. Downstream regulatory chain

The interview is the plugin's first-run conversation, and it writes a practice profile describing the team's positions. It asks about all seven because the plugin's review skill runs a seven-point sub-checklist and needs a position on each. For the first dimension, for example, the choices offered are hard no, acceptable if narrowly defined, or don't care.